A backend engineer on a budgeting tool needs spreadsheet-style calculations without any visible sheet. Her team has picked an open-source engine written in TypeScript, which everyone in chat shortens to two letters. She would like to know whether Claude has an add-on for that engine and whether the short name is enough to make it relevant.

The engine is HyperFormula, abbreviated HF, and the Handsontable Skills plugin in the Claude marketplace includes a skill for it named `hyperformula`. The skill's description says to use it when the user works with HyperFormula, which it calls a headless, open-source TypeScript spreadsheet calculation engine. One of the cases it lists is a user mentioning HyperFormula or HF. Both the full name and her team's abbreviation are therefore among the stated reasons to use the skill.